**Q: Checking my reading: Zoom Scheduler scopes don't do the admin/master pairing that much of Zoom Rooms does. It's a plain scope plus an admin one?**

Your reading is right. Granular OAuth scopes for the Zoom Scheduler API begin with `scheduler:`, and the Zoom plugin's reference in Anthropic's knowledge-work-plugins repository gives each endpoint an unsuffixed scope and an `:admin` variant rather than a `:master` one. Two examples show the shape:

```
Report analytics:
  scheduler:read:analytics
  scheduler:read:analytics:admin

get routing response (Routing Forms):
  scheduler:read:routing
  scheduler:read:routing:admin
```

Zoom Rooms Location endpoints, by contrast, are listed with `:admin` and `:master` suffixes, as in `zoom_rooms:read:location:admin` and `zoom_rooms:read:location:master`.